**Q: My Claude API agent loop seems to lose earlier reasoning. What's the most dependable way to spot that?**

On models with preserved thinking, such as Claude Fable 5.1, each `thinking` block's signature is bound to the system prompt, tools and messages that came before it, so editing earlier history invalidates the block. Detect those edits by diffing consecutive requests, as the `prefix_diff.py` script does. A request diff reads only what your harness sent, so it works whatever shape the response takes.

Three API surfaces then confirm and explain what the diff finds. From most to least reliable, they are:

1. The `input_transformations` response field, which needs the beta header `thinking-binding-controls-2026-08-01`.
2. The unpublished `anthropic-thinking-prefix-mismatch` diagnosis header.
3. The 400 message returned when `prefix_mismatch_behavior` is `"error"`.